**Worked example: a Console Admin escalates a developer's API problem**

Priya is a developer in a Console organization and does not have the Admin role. Her Claude API requests started failing on Tuesday morning. She describes the problem to Fin, Anthropic's AI support bot, but Fin finds no resolution. Because non-Admin members of Console organizations (like non-owners on Team plans) cannot reach human specialists directly, someone with the right role has to escalate for her: a Primary Owner, Owner or Console Admin. She asks Marcus, the Console Admin.

**Opening the request.** Marcus logs in to the Console, clicks his name in the lower left corner and selects "Get help." The support messenger opens in the lower right corner. He could search help resources there, but he clicks "Send us a message," then "Accept," and selects his issue. Fin passes the inquiry to the Product Support team when it needs their investigation or input.

**Writing the first message.** Since Marcus is reporting for someone else, he puts three things in his opening message: Priya's work email address, the error messages and a screenshot she sent him, and the time on Tuesday when the failures began. Supplying these up front spares an extra round of questions.

**Bringing Priya in.** The conversation contains only Marcus, because a conversation started in the messenger includes just the person who started it. When the specialist's reply arrives in his email, he answers from that thread and adds Priya in cc. From then on, her replies join the same conversation, so she can answer technical questions herself. Marcus could add an IT admin the same way.